Custom `instructions` on the `compact_20260112` edit (beta threshold compaction in the Claude Messages API) change what some models draw on when summarizing older context. Claude Fable 5.2, Fable 5.1, Mythos 5.2, Mythos 5.1, Opus 5.6, Opus 5.5, Sonnet 5.6, Sonnet 5.5 and Haiku 5.5 then summarize from the visible conversation alone. Details found only in earlier thinking blocks don't reach the summary. When the summary needs those details, keep the default prompt.